While reviewing a setup script for a music school's lesson-booking agent, a colleague asks two things: why does one command list two beta names, and should every other command do the same?

The script gives the agent access through a workload authorization grant, the beta feature of self-hosted Claude Managed Agents that gets the agent an OAuth access token for a protected MCP server. Among the access steps, only the request that creates the `wag` credential needs `self-hosted-2026-12-01`, so the other commands stay as they are. Both names appear because the `ant` CLI's `--beta` flag replaces the default beta:

```bash
ant beta:vaults:credentials create \
  --vault-id vlt_011CZkZDLs7fYzm3hXhGLUvx \
  --display-name Lessons \
  --beta managed-agents-2026-04-01,self-hosted-2026-12-01 \
  --auth '{type: wag, mcp_server_url: "https://mcp.example.com/lessons", scope: "lessons:read"}'
```